Shoppers using a price-comparison agent see nothing after they press Search, and the developer wants a short note before the first lookup and another when the work wraps up.

Progress updates fit: brief notes that Claude writes for the person watching an agent, displayed through a Messages API beta on models including Claude Opus 5.5. To get more of them, the system prompt names the moments when they are wanted. With the Python SDK:

```python
response = client.beta.messages.create(
    model="claude-opus-5-5",
    max_tokens=16000,
    thinking={"type": "adaptive", "display": "updates"},
    betas=["thinking-display-updates-2026-08-18"],
    system="Give a progress update before the first tool call and at the end.",
    tools=tools,
    messages=messages,
)
```

Under this display setting, the app shows each thinking block that has text as a status line. Claude can still skip an update or put a short remark in a text block, so the app handles both outcomes.